A doctoral student on a Claude Max plan is hoarding her usage top-ups from the Fable 5.2 launch for the final push on her thesis in April 2027. She has a sticky note on her monitor that says "don't touch until spring."

That date is too late. The top-ups are Fable limit resets, which give back usage spent on Fable models. Those issued for the Claude Fable 5.2 launch to Max plans, Ultra plans, premium seats on Team plans, and premium seats on legacy seat-based Enterprise plans expire on March 8, 2027 at 11:59 pm PT. Any reset still unused at that point lapses.

She can confirm the deadline in Settings > Usage, where the expiry date appears next to her resets. Because a reset can be used at any time before it expires, she can spend them on heavy drafting weeks in January and February.